**`forceLoginOrgUUID` with an unreadable value**

`forceLoginOrgUUID`, the Claude Desktop policy key that restricts sign-in to one organization, locks the app when its value is malformed. If an administrator deploys a value that Claude Desktop can't read as an organization ID, nobody can use Claude Desktop on that computer. Members see "Sign-in is blocked by this device’s configuration". Check the value before the device management tool deploys the policy; an Owner can copy the ID from claude.ai admin settings.